Bird's listing in the Claude marketplace says which part of Bird carries each kind of communication once Claude is connected. Email, SMS and WhatsApp go out on Bird's own sending infrastructure and carrier connections. Calls are placed on Bird SIP trunks, the connections Bird uses for voice calls. Live events reach every open browser and app over Bird Realtime. Bird says the result comes back "with a delivery timestamp or the exact failure reason instead of a guess."